# Vault endpoints in the Claude API's beta Vaults API

The Vaults API belongs to the beta section of the Claude API reference on platform.claude.com. It covers two kinds of resource: vaults, whose endpoints sit under `/v1/vaults`, and the credentials inside a vault, whose endpoints sit under `/v1/vaults/{vault_id}/credentials`. This passage deals with the endpoints for vaults themselves.

Two operations address the collection as a whole and therefore use the bare path. A `POST` request to `/v1/vaults` creates a vault, and a `GET` request to the same path lists vaults. Only the HTTP method separates the two calls.

The other operations address one vault, which the path names through the `{vault_id}` segment. `GET /v1/vaults/{vault_id}` retrieves that vault. `POST /v1/vaults/{vault_id}` updates it. The update shares its method, POST, with creation, so the presence of `{vault_id}` in the path is what marks a POST request as an update.

Deleting and archiving are separate operations with separate endpoints. `DELETE /v1/vaults/{vault_id}` deletes a vault, while archiving takes a POST request to a path that ends in `/archive`.

```
POST   /v1/vaults                      Create a Vault
GET    /v1/vaults                      List Vaults
GET    /v1/vaults/{vault_id}           Retrieve a Vault
POST   /v1/vaults/{vault_id}           Update a Vault
DELETE /v1/vaults/{vault_id}           Delete a Vault
POST   /v1/vaults/{vault_id}/archive   Archive a Vault
```

Across these six endpoints, three use POST (create, update and archive), two use GET (list and retrieve), and one uses DELETE.